**Self-test: true or false on the browser and computer use SDK toolsets**

These statements concern the beta toolset classes in Anthropic's Python and TypeScript SDKs, which connect Claude to a browser or desktop that the developer supplies.

*"A Managed Agents agent can use these toolsets."* False. They are not available for Managed Agents. Support, in beta, comes through the Messages API.

*"Microsoft Foundry has a single model list."* False. The list depends on the hosting. Microsoft Foundry (hosted on Azure) covers seven models: Claude Opus 5.5, Claude Opus 5, Claude Opus 4.8, Claude Sonnet 5.6, Claude Sonnet 5.5, Claude Sonnet 5 and Claude Haiku 5.5. Microsoft Foundry (hosted on Anthropic) covers 14.

*"Claude Fable 5.1 can drive the browser toolset on Azure-hosted Foundry."* False. The Azure-hosted list contains no Claude Fable model, no Claude Mythos model and no Claude Opus 5.6. A Foundry user who needs one of them looks to the Anthropic-hosted option.

*"On Google Cloud, who manages the models changes the list."* False. Claude Models on Google Cloud (Anthropic managed) and Claude Models on Google Cloud (Google managed) both match the Claude API and Anthropic-hosted Foundry. In beta through the Messages API, all four list Claude Fable 5.2, 5.1 and 5, Claude Mythos 5.2, 5.1 and 5, Claude Opus 5.6, 5.5, 5 and 4.8, Claude Sonnet 5.6, 5.5 and 5, and Claude Haiku 5.5.

*"The computer use tool is made up of many tools."* True. It consists of 17, and the SDK's computer toolset is what runs it, letting Claude see desktop screenshots and use the mouse and keyboard.